**Body fields `anthropic_beta` and `anthropic_version` at a Claude Code gateway**

A gateway that rewrites request bodies has to keep two fields exactly as Claude Code sent them when traffic arrives on `/model/{model}/invoke` or `/model/{model}/invoke-with-response-stream`: `anthropic_beta` and `anthropic_version`. A token-counting route at `/model/{model}/count-tokens` can be served too, but it is optional. Those paths and fields identify the Amazon Bedrock InvokeModel format. Claude Code uses it when two environment variables are both set, `CLAUDE_CODE_USE_BEDROCK=1` and `ANTHROPIC_BEDROCK_BASE_URL`.